**Writing a test for the out-of-funds path**

Before launch, a developer of a podcast-transcript summarizer wants a mock that replays exactly what her server will see when a job exhausts its allowance. She needs the events and their order.

The summarizer uses Claude Managed Agents sessions created with a budget, a cap on consumed list cost at which work pauses. On the session's event stream (`GET /v1/sessions/{id}/events/stream`), that pause arrives in three steps:

1. `session.thread_status_idle` with `stop_reason: budget_reached`, sent for each thread as it pauses.
2. `session.usage`, a snapshot of cumulative usage and tracked list cost.
3. `session.status_idle` with `stop_reason: budget_reached`.

Her mock should emit step one per pausing thread. It should also cover one variation: a thread whose last request crosses the cap and finishes its turn reports `end_turn`, while the session-level event still says `budget_reached`.